A solo in-house attorney at a publishing company has a vendor contract whose data terms live at a link, and she wants to know how to get them properly reviewed.

For a DPA (the document holding the data terms) incorporated by URL, the vendor-agreement-review skill in Anthropic's commercial-legal plugin has Claude offer two routes. One is to hand the DPA to `/privacy-legal:dpa-review` for a separate review, provided the privacy-legal plugin is installed. The other is to fetch and read the DPA inline before completing the data-protection analysis in Step 3, the term-by-term comparison.

If she has privacy-legal installed, Claude is told to offer the handoff explicitly. The skill says `/privacy-legal:dpa-review` is built for DPA work and will catch subprocessor, SCC (standard contractual clauses) and breach-notification issues that vendor-agreement-review only flags at the gate.